**`order_by` and the ranked rows that replace Claude Enterprise time buckets**

`order_by` sets the order of rows in the beta Usage and Cost Analytics API. Rows can be ranked by a chosen metric across the whole range or ordered by time bucket. There is a row for every combination that has data, and `limit` counts those rows. The legacy Claude Enterprise `usage_report` and `cost_report` are organized differently. They return time buckets from oldest to newest, include the empty ones, keep no more than the top 100 groups inside each bucket, and apply `limit` to buckets.